Each time her agent edits a spreadsheet, Lena, a finance tools developer, opens the file by hand just to make the formulas compute fresh values. She would like a command for that chore.

The Excel demo agent, a Claude Agent SDK demo in `excel-demo/agent` of the anthropics/claude-agent-sdk-demos repository, has one. Its xlsx skill, the files that supply its spreadsheet abilities, includes a Python script named `recalc.py` that uses LibreOffice to recalculate formulas. From the agent folder, she activates the virtual environment and runs the script:

```bash
source .venv/bin/activate
python .claude/skills/xlsx/recalc.py <excel_file> [timeout_seconds]
```

The first argument is the file to process. The second, a timeout in seconds, is optional. With the demo's sample budget file and a 30-second timeout, the call is:

```bash
python .claude/skills/xlsx/recalc.py Budget_Tracker.csv 30
```